**Share chats and Share cloud sessions**

Share chats and Share cloud sessions are the two settings that together govern sharing of agentic conversations in the unified Claude experience, the Claude Enterprise merger of Chat and Cowork. A conversation in which Claude did agentic work, such as running code or creating files, can be shared only when both settings are on. Having just one of them on isn't enough.